Status 503 from the Compliance API's List chats or Get chat messages endpoint can mean that the API was unable to read the tags (user-set key-value labels such as a cost code) of a Claude Enterprise chat. The request should be sent again with backoff. The effect is wider on List chats, where a single chat with unreadable tags causes the entire page of results to fail.